Developers who see External Storage calls succeed with no beta setting may assume that attach and detach calls need none either. They do need one. In the Enterprise Frontier Safeguards beta, the `ant` CLI and the Anthropic SDKs supply the beta header unprompted only for External Storage requests, the ones about Anthropic's record of your Amazon S3 bucket for customer-owned storage. A workspace request that sets `inference_data_privacy` goes out without it unless you act. SDK users pass the value `efs-2026-10-01` themselves, and CLI users add it through `--beta`.

```
anthropic-beta: efs-2026-10-01
```